**`permissions.defaultMode` on cloud providers**

The `permissions.defaultMode` setting chooses the permission mode, meaning which actions Claude takes without asking, that a Claude Code session starts in. On Amazon Bedrock, Google Cloud's Agent Platform, Microsoft Foundry, and signed-in Claude apps gateway sessions, set it to start interactive terminal and VS Code sessions in something other than auto mode. This example selects Manual mode through its config value, `default`:

```json
{
  "permissions": {
    "defaultMode": "default"
  }
}
```

The VS Code extension's mode indicator is the other way to pick a mode there.